Keeping costs, labor tasks (faenas), harvest, irrigation, warehouse and payroll together in one place is the job of a cloud platform that agricultural operations across Latin America use for farm management. That platform is called AGRI. This description comes from the Claude marketplace entry for agri-mcp.tcit.cl, the connector that links Claude to an AGRI account.